# Troubleshooting network access after Claude Code 2.1.352

These entries cover changes released on December 17, 2026.

**A sandboxed command on macOS needs a service on localhost.**
Use `sandbox.network.allowLocalPorts`. The setting was added so that commands in the macOS sandbox can connect to specific localhost ports.

**Node cannot reach a host that the sandbox allows.**
This affects Node's `fetch` and `https` in the macOS and Linux sandbox. Since 2.1.352, Claude is told to try again with an environment variable set:

```
NODE_USE_ENV_PROXY=1
```

Sandbox auto-allow started accepting that variable in the same release.

**A proxy rule misses some model requests.**
Check how the rule matches paths. For Pro, Max and Ultra sessions with custom certificate or TLS settings, 2.1.352 moved some model requests to paths under `/v1/messages/`. The release also announced that, on January 5, 2027 or later, all paid subscriptions behind a proxy or custom CA would send some requests to those paths. Write the rule to match the prefix:

```
/v1/messages
```

A rule that matches only that exact path will not cover the paths beneath it.

**Claude Tag should reach part of a site, and not the rest.**
For Claude Tag, an admin edits the allowed domains in the access bundle. The release added path patterns there, which let the admin permit selected paths on a domain.